Reviewing a colleague's work, privacy counsel Hana notices that the reasons given for an AI system's legal category carry a bracketed note telling her to check them. The note comes from the classification walk-through of the ai-inventory skill in Anthropic's claude-for-legal ai-governance-legal plugin.

That walk-through produces four values: `role`, `role_basis`, `tier` and `tier_basis`. The role and tier are the system's EU AI Act classifications, and each basis gives the reason. Both bases are tagged:

```
[verify against current AI Act text]
```

The skill explains that the tag is not hedging: the article mapping is complex and the AI Act is still phasing in. The lawyer owns verification, so the check falls to Hana. The walk-through's first step asks "Who does what to this system?", and the resulting `role_basis` is written in one sentence.